Because injury cases hinge on timelines, a model used for them must be precise about the dates and order of a client's treatments. Accuracy across enormous records matters as much. On the first need, Eve Legal's product chief singled out Claude's temporal reasoning; on the second, which Eve measures as "faithfulness and grounding on long documents," he said that "Claude always stands at the top." Eve's default for its most complex work was then Claude Opus 4.8. Both assessments come from Matt Noe, Eve's Co-founder and Chief Product Officer, in Anthropic's case study.